`WorkloadIdentityCredentials` in the Anthropic Python SDK authenticates a client through Workload Identity Federation. An Azure workload passes it a function returning the Microsoft Entra token string, plus the federation rule, organization, service account and workspace IDs. This example for VMs and VM Scale Sets uses the Azure Instance Metadata Service, with `<APP_ID>` as the audience app registration's client ID.

```python
import os

import anthropic
import requests
from anthropic import WorkloadIdentityCredentials


def fetch_entra_token() -> str:
    response = requests.get(
        "http://169.254.169.254/metadata/identity/oauth2/token",
        headers={"Metadata": "true"},
        params={"api-version": "2018-02-01", "resource": "api://<APP_ID>"},
        timeout=5,
    )
    response.raise_for_status()
    return response.json()["access_token"]


client = anthropic.Anthropic(
    credentials=WorkloadIdentityCredentials(
        identity_token_provider=fetch_entra_token,
        federation_rule_id=os.environ["ANTHROPIC_FEDERATION_RULE_ID"],
        organization_id=os.environ["ANTHROPIC_ORGANIZATION_ID"],
        service_account_id=os.environ["ANTHROPIC_SERVICE_ACCOUNT_ID"],
        workspace_id=os.environ.get("ANTHROPIC_WORKSPACE_ID"),
    ),
)
```